A subscription software company has issued a new billing key, and Claude must start using it in the support channel on Slack. The developer wants a script to do the swap.

The Claude Tag API (beta, Claude Enterprise organizations only) does this by updating the credential in the Claude Tag Bundle, which holds secrets for outside services. A `bearer` credential is an API key or token sent in an HTTP header. With the Python SDK and a key that has the `write:claude_tag` scope:

```python
import os
import anthropic

client = anthropic.Anthropic()

secret = os.environ["NEW_BILLING_API_KEY"]

credential = client.beta.organization.claude_tag.bundles.credentials.update(
    "apc_01SvpyRQK3nN6eH9uhRA7n1q",
    bundle_id="capp_011CZkZjLP1cWxj5EtMmdgbq",
    auth={
        "type": "bearer",
        "headers": [{"name": "Authorization", "value": f"Bearer {secret}"}],
    },
)
```

The `headers` list must include every header the credential needs, unchanged ones too. Each value is written whole, including the `Bearer` scheme.